**Surely Anthropic's servers remember how much budget a task has used, even if I rewrite the history on my end?**

They don't. When your own code compacts or rewrites the messages between requests, for instance by swapping earlier exchanges for a summary, the server has no memory of what was spent before that point. With task budgets (beta on the Claude API, header `task-budgets-2026-03-13`, supported on models such as `claude-opus-5-6`), the optional `remaining` field of `task_budget` defaults to `total` when omitted, so the countdown would reset. Send `remaining` on the next request and it picks up where it stopped.

This concerns client-side rewriting. Server-side compaction during a turn behaves differently: it doesn't reset the budget, and tokens the turn consumed beforehand still count.